**Fallback branches in an EFS routing function**

*My routing code has one `else` for everything that isn't an Enterprise Frontier Safeguards (EFS) customer. How many branches should it really have?*

Three. A platform offering EFS on the Claude API splits the remaining traffic like this:

| Request for | Route |
| --- | --- |
| A customer who gets zero data retention (ZDR) instead of EFS | The workspace for ZDR traffic |
| A customer with neither EFS nor ZDR | The workspace without EFS |
| Your own use | Your internal organization, with no user profile ID |

The third branch differs the most: it uses your internal organization, and the request carries no user profile ID.